**Q: Smartest Claude model? And what's the catch?**

Claude Opus delivers the highest level of intelligence of Claude's three model families, the other two being Claude Sonnet and Claude Haiku. It is designed for complex scenarios that require sophisticated reasoning and planning. The catch comes in two parts: latency, meaning the time you wait for a response, is moderate, and the cost is higher. You pay more and wait longer in exchange for the extra intelligence. If response time is your critical constraint, Claude Haiku is the fastest family, and Claude Sonnet offers a balance of intelligence, speed and cost.